Code that manages workspace members through Anthropic's Admin API deals with role names that differ from the organization-level ones. A Claude Console organization role such as `developer` or `admin` belongs to one list, and workspace roles belong to another. The workspace list has four entries and no Claude Code variant: `workspace_billing`, `workspace_admin`, `workspace_developer` and `workspace_user`.